**Q: We filter domains in our Messages API requests today and are moving to Claude Managed Agents. Do I need to learn a different set of parameter names?**

The names carry over. Managed Agents (beta) uses the same `allowed_domains` and `blocked_domains` fields that you set in the Messages API. What changes is their location. In the Messages API they sit on the `web_search` or `web_fetch` tool in the request. In Managed Agents they sit on the `web_search` and `web_fetch` entries of the agent toolset, in its `configs` list.

Each of those entries takes one of the two lists: `allowed_domains` means the tool can reach only those hosts, and `blocked_domains` means it can never reach them. Because each tool carries its own list, search and fetch can have different restrictions.